**Q: I keep staring at the screen while Claude Code grinds through long refactors. Can it ping me when it's done so I can get coffee?**

It can, with a hook. Hooks are shell commands that fire on Claude Code events. For your case, you want a `Stop` hook that sends a desktop notification, which lets you kick off a long task, walk away, and get pinged the moment it finishes.

There's no need to write the script yourself. Give Claude this request:

```
add a Stop hook that sends a desktop notification when you finish
```

Claude writes the script and wires it up for you.